A cruise line's platform team collects requests about Claude in Slack. Entertainment wants it switched on in one channel. Shore excursions wants its whole workspace to act alike. The CTO wants to sign off on each channel before Claude speaks there, and the engineers want the configuration kept in their repository.

Each request is a reason to change Claude Tag settings, which control whether Claude is on in Slack and how it behaves. The Claude Tag API, a beta for Claude Enterprise organizations, serves all four: turning Claude on or off in one channel, giving a workspace's channels the same behavior, approving channels before Claude answers, and keeping Slack configuration in a repository.

One check comes first. An organization that already uses Terraform should manage Claude Tag with Terraform instead. A channel that is meant to follow its workspace and the organization's Slack defaults needs no change.